Minutes after sending a large set of translation requests to Claude, a localization engineer named Dmitri notices that his prompt names the wrong target language. The job is still running, and he wants to stop it.

What he sent is a Message Batch, the Claude API's name for a group of Message creation requests submitted together. The endpoint he needs is Cancel a Message Batch:

```
POST /v1/messages/batches/{message_batch_id}/cancel
```

He replaces `{message_batch_id}` with the ID of his batch and sends the call with the `POST` method. Timing is the condition that applies: a batch may be canceled any time before processing ends. Because Dmitri's batch has not finished processing, he is still inside that window and can start the cancellation.